**Is everything in Anthropic's Bio-Research plugin under Apache 2.0, MCP servers included?**

No. The plugin states the Apache 2.0 license for its skills, meaning the five analysis workflows such as Single-Cell RNA QC and Nextflow Pipelines. The MCP servers in the Bio-Research plugin are a different matter, because they are provided by their respective authors, such as BioRender, Owkin or OpenTargets. To learn the terms for a particular server, read that server's own documentation.